**Some of my Claude Code `Bash` tool events have a `description` parameter and others don't. I assumed every Bash event had the same fields.**

They don't, because two tools report `tool_name` as `Bash` on the `claude_code.tool_result` OpenTelemetry event. With `OTEL_LOG_TOOL_DETAILS=1` set, the event has a `tool_parameters` JSON string. For Claude Code's Bash tool, it includes `bash_command`, `full_command`, `timeout`, `description` and `dangerouslyDisableSandbox`. The desktop app's workspace Bash tool uses the same `Bash` name but includes only `bash_command`, `full_command` and `timeout`. An event from the workspace tool therefore has neither `description` nor `dangerouslyDisableSandbox`, and your parser should treat those two as optional.